**`kubectl rollout restart` completes the environment key renewal**

`kubectl -n cma rollout restart deployment/cma-dispatcher` is the second of two commands that renew the chart-created environment key of self-hosted Claude Managed Agents. It restarts the dispatcher, the component that polls the server for work, so that it reads the new key stored by the first command. Run both from the top directory of the installed release's archive, at least once in the key's last 60 days:

```bash
helm upgrade cma-server kubernetes/server/chart --namespace cma-server -f cma-server-values.yaml --wait
kubectl -n cma rollout restart deployment/cma-dispatcher
```